A transformation director at an insurance company has collected eleven proposals for trying AI, nine of them from the finance department. He is unsure how many to approve and whether to keep them all in the team that seems keenest. Anthropic's Enterprise AI Transformation Guide suggests a much shorter list: one or two initial projects. Each of these pilots should demonstrate AI's value while also building organizational capability.

On the question of where they sit, the guide says that the pilots should span different business functions, and its reason is to showcase AI's versatility. Following that advice, the director would not pick two finance proposals. He might approve one from finance and one from another function, so that colleagues see AI at work on different kinds of tasks.